# Choosing a Type of In-Meeting Zoom App

The In-Meeting Apps guide in the Zoom plugin for Claude, part of Anthropic's knowledge-work-plugins repository, recognizes five types of Zoom App that run during meetings. The questions below lead to each type and to the key APIs that the guide lists for it.

**Should the app sit next to the meeting?** Build a sidebar app. It is a panel alongside the meeting, and its key APIs are `getMeetingContext` and `shareApp`.

**Should the app be full-screen?** Build an immersive app. This type uses the full-screen Layers API, with `runRenderingContext` and `drawParticipant` as its key APIs.

**Should the app overlay the camera?** Use camera mode, which the guide describes as a virtual camera overlay. It is started with this call:

```javascript
runRenderingContext({ view: 'camera' })
```

**Is the app built around shared state?** Choose Collaborate, the shared-state type. Its key APIs are `startCollaborate`, `connect` and `postMessage`.

**Does the app need no visible interface?** Build a background app. It runs without visible UI and depends on events and REST API calls.

Two of the five types have an API in common: the immersive app and camera mode both rely on `runRenderingContext`. The full set of five is sidebar app, immersive app, camera mode, Collaborate and background app.